The `model` argument of `anthropic_beta_bedrock_agent`, the Anthropic Terraform provider resource for a Claude Managed Agents agent on Amazon Bedrock, is required and identifies the model by an Amazon Bedrock inference profile ID. Such an ID begins with a prefix like `us.`, `eu.` or `global.`, and that prefix decides where the model runs.

```terraform
model = { id = "us.anthropic.claude-sonnet-5-5" }
```